During a bad release at a grocery-delivery service, one engineer rolls the shopper-support plugin back to yesterday's build while another uploads a hotfix. The hotfix upload comes back with `409` and no `error_code`, and the second engineer starts inspecting the archive for mistakes.

This status does not point at the archive. In the Claude Enterprise Plugins API, `POST /v1/organizations/plugins/{plugin_id}/versions` returns `409` without an `error_code` when another upload to the same plugin, or a change to its served version, is still in progress. The rollback was such a change. The fix is to retry shortly.

An upload script should look at `error_code` before retrying, because `409 skill_name_taken` needs a rename or removal instead. The rollback also pinned the plugin, so the hotfix will be stored but not served until someone chooses it.